A hook event, a matcher group, and a hook handler are the three nested levels of a Claude Code hook configuration, which is written in a JSON settings file. The hook event is the lifecycle point to respond to, such as `PreToolUse` or `Stop`. The matcher group filters when the hook fires, for example only for the Bash tool. Each group holds one or more hook handlers, and a handler is the shell command, HTTP endpoint, MCP tool, prompt, or agent that runs on a match.

```json
{
  "hooks": {
    "PreToolUse": [
      {
        "matcher": "Bash",
        "hooks": [
          {
            "type": "command",
            "command": "/path/to/check.sh"
          }
        ]
      }
    ]
  }
}
```